Kwame is debugging a logistics agent that gives odd delivery estimates. He has been sprinkling print statements through every tool function to see what each one hands back to Claude, and he would prefer a single place to look.

The Anthropic TypeScript SDK's tool runner, `BetaToolRunner`, offers `generateToolResponse(signal?)`. The method gets the tool response for the last assistant message, if any tools need to be executed. Kwame checks that a response exists before reading its `content`:

```ts
for await (const message of runner) {
  const toolResponse = await runner.generateToolResponse();
  if (toolResponse) {
    console.log('Tool results:', toolResponse.content);
  }
}
```

The optional argument is an `AbortSignal`, which is passed to the tools' `run` methods. When Kwame leaves it out, as above, the method defaults to the signal from the runner's request options.